Docfarm, a plugin in the Claude marketplace that turns content into shareable links, can present a link in four formats: slides, self-reading decks, A4 layouts or web portals. According to the plugin's listing, the presentation automatically matches the way the viewer prefers to consume the material.